A contractor building a trivia-night question writer for a pub chain needs a credential to run the app locally. She holds the Workspace Limited Developer role in the project's Claude Platform workspace and assumes that "limited" means asking someone else for a key.

She can make one herself. Three workspace roles can create API keys in their own workspace: Workspace Limited Developer, Workspace Developer and Workspace Admin. All three can create the same two key types, personal keys and legacy workspace keys.

The Claude Code workspace, which Anthropic creates automatically when a member first signs in to Claude Code with a Claude Console account, is the exception. Keys can't be created there by hand from the Console, because Claude Code mints a per-user key at sign-in. Service account keys, default workspace keys and organization-scoped keys depend on the organization role instead.